After a Friday deploy, a Go service that grades code-review comments starts failing on every call to the Claude API with a 400 error. The single change in the release was the model, bumped to a Claude 4.7 model. The request still sets a token cap on Claude's reasoning.

That cap is the culprit. It is the extended thinking parameter `budget_tokens`, and Claude 4.7 and later models reject it with a 400 error. Searching the repository for the snake-case name can miss it, because SDK spellings differ: the Go and C# SDKs call it `BudgetTokens`, while the Java and PHP SDKs call it `budgetTokens`.

The developer removes `BudgetTokens` from the request, moves the service to adaptive thinking, and sets thinking depth with effort, which is the configuration to use on Claude 4.6 and later models.